Suppose you are writing a shell script of cURL calls to connect your own Google Cloud Storage bucket to Claude Platform, using the Admin API and the customer-owned storage feature of Enterprise Frontier Safeguards (beta). Each call in that script carries one version value, `2026-10-21`, and one beta value, `efs-2026-10-01`. The first is sent in the `anthropic-version` header and the second in the `anthropic-beta` header. As cURL options, they look like this:

```bash
-H "anthropic-version: 2026-10-21" \
-H "anthropic-beta: efs-2026-10-01"
```